Initiating Coverage is one of four uses that the Equity Research plugin for Claude lists on its marketplace page. The listing illustrates it with this prompt: "Draft an initiating coverage report for Shopify with a bull/bear framework". Shopify is the example company, and the prompt specifies how the report should be organized, with a bull/bear framework that sets the optimistic case beside the pessimistic one.